**Can I rely on 400 errors to tell me which features fall outside HIPAA readiness?**

No, because the errors catch only some cases. On the Claude API, a feature that isn't HIPAA eligible stays outside HIPAA readiness even when the request succeeds, and protected health information (PHI) must not be sent through it.

Both behaviors exist. The browser use tool is not covered under HIPAA readiness, yet requests that include it are not blocked. Thinking titles are not eligible either, and a HIPAA-enabled organization that sends the `thinking-display-titles-2026-12-01` beta header gets a `400` error. Check each feature's HIPAA eligibility directly rather than inferring it from the response.